An on-call engineer's search turns up a single Slack message reading "rolled it back", attributed only to a user ID. She cannot tell what was rolled back, what led to it, or who wrote it.

The slack-search skill, part of the partner-built Slack plugin in anthropics/knowledge-work-plugins, names three tools for following up once relevant messages are found. `slack_read_thread` gets the full thread context for any threaded message. `slack_read_channel`, used with `oldest`/`latest` timestamps, reads the surrounding messages for context. `slack_read_user_profile` identifies who a user is when their ID appears in results.

For the engineer's message, reading the thread shows the discussion it belongs to if it is threaded, reading the channel between two timestamps shows what was posted around it, and the profile lookup puts a person to the ID.